`defer_loading` is an optional tool definition property in the Claude API that leaves a tool out of the initial system prompt. The tool is loaded later, on demand, once tool search returns a `tool_reference` for it. Every tool supports the property except the wait tool. On the computer use and browser use toolsets, where one entry declares several member tools, it is set for each member inside `configs` and never on the entry, and all enabled members must share the same value.